**Our team manages plugins through the Claude Code extension for VS Code. What changed in the Manage plugins dialog in 2.1.285?**

Three things changed in Claude Code 2.1.285. First, there is a plugin options form: installing a plugin that has options asks you for the unset ones, and a gear on the plugin's row lets you change them later. Second, when a plugin action fails, a popup opens that explains the failure and offers the fix where there is one. Third, the dialog asks before it removes a marketplace or turns off a plugin that your project's shared `.claude/settings.json` turns on.